A regulatory lead at a small device company has a prototype and a rough idea of how it should be tested in patients, but no study document yet. She wonders whether Claude Code can help her get from that idea to a written plan.

The clinical-trial-protocol-skill does this. It lives in Anthropic's life-sciences GitHub repository, the Life Sciences Marketplace for Claude Code, and generates clinical trial protocols for medical devices or drugs. It starts from an intervention idea, meaning the device or drug to be studied. Its architecture is modular and waypoint-based: the work is split into separate steps, and analysis data is saved as files called waypoints.

She installs it by adding the marketplace and then the plugin:

```bash
/plugin marketplace add anthropics/life-sciences
/plugin install clinical-trial-protocol@life-sciences
```